Linear, listed in the Claude Marketplace as a product development system powered by Claude, offers a way to "turn conversations into work." Its listing says that teams can create issues, organize projects, and update plans, and that they can do these three things without switching away from the discussion they are having.